**What's a good prompt to check that all three tools in the Bedrock reminder project are connected, and what should I expect to see?**

Claude Academy's "Claude with Amazon Bedrock" course tests with this request: "Set a reminder to go to the doctor. The appointment is in 100 days". It triggers three tool calls in sequence:

1. `get_current_datetime` fetches today's date.
2. `add_duration_to_datetime` adds 100 days to that date.
3. `set_reminder` creates the reminder.

The output includes the calculated future date and a confirmation that the reminder was set. In the course's sample run, the printed reminder was "Go to the doctor appointment" for 2025-07-12T00:00:00. Your date will depend on the day you run it. The provided `set_reminder` only prints, so no real reminder is scheduled.